Code that reads a Claude API response's content straight away, without looking at the stop reason, gains a check during a model migration: `stop_reason: "refusal"` is tested first. Fallback code that a team wrote against earlier preview shapes is brought up to date in the same migration. Both edits come from the `claude-api` Agent Skill, which makes them when a developer invokes `/claude-api migrate`.